`create_stream()` is the streaming method on `client.messages()` in the Anthropic Rust SDK, the beta async library for the Claude API. Given request parameters, it returns events as they arrive instead of one finished reply. Chaining `accumulate()` onto the call before `.await` makes the SDK build the full message as well, and `final_message()` on the stream returns that message.

```rust
let stream = client.messages().create_stream(params).accumulate().await?;
let message = stream.final_message().await?;
```